**Learning a subagent's model after a mid-turn swap**

A model swap in the middle of a turn can change a subagent's model, which raises the question of what model the subagent resolved to. Release 0.3.212 of the Claude Agent SDK for TypeScript began answering that question for consumers. In the case where a swap changed the subagent's model, the resolved model is included in the output of the Agent tool.